A freelance designer keeps years of project files on her everyday Mac. She is curious about letting an AI agent drive the computer and asks whether she can simply try it on that machine.

For the computer-use-best-practices quickstart in Anthropic's anthropics/claude-quickstarts repository, the README says that running the agent outside a virtual machine is "strongly discouraged". The reason is that the agent has full control of the mouse, keyboard and screen. The README lists what it has no safeguards against: taking screenshots that contain sensitive information and uploading them to the API, deleting or overwriting important data, and opening and operating any application on the machine. On her everyday Mac, her project files would be exposed to those risks. The README's instruction is to run the agent inside a disposable macOS VM.